Priyanka runs networking for a logistics company, and her team had long pointed Claude Code at a VPC endpoint for Amazon Bedrock. After developers signed in to the organization, she noticed model requests going to Bedrock's default address.

The private address lived in each computer's managed settings as `ANTHROPIC_BEDROCK_BASE_URL`. Once Claude Code in the terminal uses the connection defined in the Enterprise Admin Console, that connection overrides a private provider address in the managed settings. Her provider's base URL field on the console's **Connection** page was empty, so requests fell back to the provider's default address.

To keep the private route, she opens **Organization settings > Desktop 3P**, goes to **Connection**, and types the VPC endpoint into **Bedrock base URL**. Other providers have their own base URL field for the same purpose. Claude Desktop and Claude Code then both send requests to that address.